**Which value goes in `custom_tool_use_id`?**

*Claude Managed Agents, TypeScript SDK. Do I put the tool's name there, or generate an ID myself?*

Neither. When the agent calls one of your custom tools, the session emits an `agent.custom_tool_use` event, and that event has its own `id`, an event ID that looks like `sevt_abc123`. Copy that `id` into the `custom_tool_use_id` field of your `user.custom_tool_result` reply. Inside a handler where `event` is the `agent.custom_tool_use` event, that means `event.id`:

```typescript
await client.beta.sessions.events.send(session.id, {
  events: [
    {
      type: "user.custom_tool_result",
      custom_tool_use_id: event.id,
      content: [{ type: "text", text: "All 42 tests passed." }],
    },
  ],
});
```

The tool's name arrives separately as `event.name`, which you use to choose what to run.